**Sharing-rules check in the experiments prompt**

In AI Fluency for Scientists, a beta Claude Academy course, the prompt that asks Claude to create the "experiments" file (a table of five AI experiments) ends with a check against the learner's sharing rules, their own rules on what data to give an AI:

```
Tell me if any experiment needs material that my sharing rules say not to share, and suggest an openly available substitute.
```

The learner thus asks for both a flag on each conflicting experiment and replacement material.